About 20 percent more output tokens per task is the price Anthropic measured on coding tasks for getting Claude Fable 5.2 to write a message before its first tool call in every run. The same change also asks for short updates and a self-contained closing summary. It is this addition to the system prompt, which signals intent:

```text
Before you start, say in a line what you're about to do; brief updates while you work help the user follow along. Close with a short recap that stands on its own (what you found, what you did, and what's next), so a reader who only sees the last message has the full picture.
```